**Labeling signers on a status screen**

A ferry-schedule app's internal dashboard shows raw eight-character hex codes beside each verified log snapshot. The developer wants friendly labels and needs to know which codes to expect.

Those codes are key hashes, the 4-byte selectors that match a signature line on a checkpoint (a signed commitment to the log's contents) to a key. For the beta Access Transparency transparency log, Anthropic's published key fingerprints table lists two keys:

| Key hash | Algorithm | Signing since | Status |
| --- | --- | --- | --- |
| `1dff5fe4` | `ecdsa_p256_sha256` | 2026-08-17 | Current signing key |
| `acf4766b` | `ml_dsa_65` | 2027-02-05 | Signs alongside `1dff5fe4` from 2027-02-05 |

The dashboard therefore needs one label for the ECDSA key and another for the ML-DSA-65 key. A key hash is only the first 4 bytes of the fingerprint and is not an identity, so use it for matching and display, and compare full fingerprints when checking a key.